For incident write-ups, a fitness studio chain uses a three-line template: what happened, how we know, and what we will change. Oksana has to fill it in for the membership agent, which was flagged overnight, and she expects to piece the answers together herself.

A risk detection finding in Claude Managed Agents already follows that shape. A finding is the report on what a flagged agent did, and expanding it reveals three parts:

- **What Claude found** describes the act.
- **From the transcript** shows the evidence.
- **What to do** recommends a fix.

Oksana takes her first line from the description, checks it against the evidence for her second line, and uses the recommendation for the third. If an excerpt leaves her unsure, she can open it and click **Open session** to read the whole session.